**Is there anything on the Enterprise plan that catches a shady plugin before our people use it?**

*We run Claude on the Enterprise plan. My worry is a skill that looks useful but quietly ships files somewhere. Does Claude check for that?*

Yes. The Enterprise plan includes skill and plugin security scanning. Claude examines the skills and plugins your organization adds and looks for signs that they misuse the access they're given, such as sending someone's files to a service that person didn't choose. Anything that fails the scan is kept from being used.

Passing shows only that this kind of misuse wasn't found, so keep adding skills and plugins from sources you trust. Scanning doesn't apply to organizations with customer-managed encryption keys (CMEK), zero data retention (ZDR), or HIPAA configurations.